A subtitle studio's audit log turns each revision identifier into a date by treating it as a number. After the `skills-2025-10-02` beta header was removed from its Claude API calls, the conversion started throwing errors.

Under that header, the Skills API identified versions of an Agent Skill by epoch-microsecond strings, as in `latest_version: "1759178010641129"`. The current API uses version IDs such as `"skver_01AbCdEfGhIjKlMnOpQrStUv"`, both in URLs and in the Skill's `latest_version_id` field, so the log should store the ID as a plain string.

Two details ease the move. IDs captured during the beta with the `skill_version_` prefix are still accepted as input. And when the studio only needs the newest version, a single call resolves it:

```
GET /v1/skills/{skill_id}/versions/latest
```